**Why a summary is sent after you step away from Claude Code**

After you leave a long Claude Code conversation alone for about an hour, your next message may go out with a summary in place of the full history. Claude Code compacted the conversation while you were gone, a behavior called idle compaction, which is on by default for conversations that qualify. The Boolean that governs it, default `true`, is valid in user, project, local, and managed settings from v2.1.290 onward. Its name is `idleCompaction`.